Board-game cafés license a rules-lookup assistant that sends Claude the same thick rulebook with each question. Players ask something, play for twenty minutes, then ask again. The developer read an early tutorial saying that the longer-lived cache was an opt-in beta, and she hesitates to depend on it.

That tutorial is out of date. Prompt caching on Claude Platform, which caches prompt content such as the repeated rulebook, has a 5-minute duration and a 1-hour duration. Gaps of twenty minutes outlast the first and fit inside the second. As of August 13, 2025, the 1-hour cache duration no longer required a beta header. She can use the 1-hour duration for the rulebook without adding a beta header for it, and any code that still sends one only for this purpose can drop it. The 1-hour cache duration guide gives further detail.